`@JsonTypeName` on a tool class sets the tool's name in the Anthropic Java SDK. Without it, the SDK names a class-defined Claude tool by converting the simple class name to snake case, as when `GetWeather` becomes `get_weather`. With the annotation present, its value is used exactly as written.

```java
@JsonTypeName("lookup_weather")
static class GetWeather {
    public String location;
}
```

This class defines a tool named `lookup_weather`.